**Per-token rates for the two Opus versions**

*Filling in a spreadsheet. Rates for Claude Opus 5.5 and Claude Opus 5.6? Can both share one row?*

They can share the rate cells. Claude Opus 5.5 costs $4.00 USD per million input tokens and $20.00 USD per million output tokens, and Claude Opus 5.6 has the same prices. Keep the token counts separate, though, because they can differ between the two models. Cost is price multiplied by tokens, so an estimate built on Claude Opus 5.5, such as Anthropic's $556.00 USD for summarizing 1,000 sublease agreements of 300,000 characters each, is only a guide for Claude Opus 5.6. For a firmer number, run a few of your documents on `claude-opus-5-6` and price the resulting token counts.